**Three ways to point at a memory: path, ID and content hash**

Each memory in a Claude Managed Agents memory store (public beta, header `agent-memory-2026-07-22`, set automatically by the SDK) is one text file of up to 100KB. Host-side write calls in the Python SDK refer to it through three different values, and each has its own job.

The *path* names a location. `memories.create` is addressed by path, with the store ID as its first argument:

```python
mem = client.beta.memory_stores.memories.create(
    store.id,
    path="/preferences/formatting.md",
    content="Always use tabs, not spaces.",
)
```

Creation succeeds only at a free path. When the path is occupied, the API answers `409` with `memory_path_conflict_error`, and the error's `conflicting_memory_id` identifies the memory already there.

The *ID*, prefixed `mem_...`, names an existing memory. `memories.update(mem_id, memory_store_id=..., path=..., content=...)` is addressed by this ID. In that call `path` is a value to be changed, like `content`, and a single update may set either one or both.

The *content hash*, `content_sha256`, stands for the content that the caller last saw. It supports optimistic concurrency, in which a write carries a check that nobody changed the data since it was read. `memories.update` takes this check in its `precondition` argument, and `content_sha256` is the only supported precondition type. Code that reads, modifies and writes back a memory uses it to avoid clobbering a concurrent writer. A mismatch produces `409` with `memory_precondition_failed_error`, and the caller should read the memory again and retry against the fresh state.

| Value | Where it is used | `409` error it relates to |
| --- | --- | --- |
| `path` | Address for `create`; new name in `update` | `memory_path_conflict_error` |
| `mem_...` ID | Address for `update` | — |
| `content_sha256` | `precondition` on `update` | `memory_precondition_failed_error` |